The Zoom Plugin is a Zoom developer plugin kept in the `partner-built/zoom-plugin` directory of the anthropics/knowledge-work-plugins repository on GitHub. It is centered on two kinds of content: workflows written as `SKILL.md` files, and reference material about Zoom products. Its README describes it as a Claude plugin for planning, building and debugging Zoom integrations.